# Code review: a managed settings file that requires sign-in from Claude Code

**Proposed change:** deploy this file to Windows developer computers so that Claude Code requires sign-in to the organization we manage in the Enterprise Admin Console. Sign-in from Claude Code is already turned on.

```json
{
  "forceLoginOrgUUID": "xxxxxxxx-xxxx-xxxx-xxxx-xxxxxxxxxxxx",
  "enforceAnthropicSignIn": "true",
  "requiredMinimumVersion": "2.1.336"
}
```

**Blocking: the quoted value.** `enforceAnthropicSignIn` has to be `true` without quotation marks. As written, Claude Code won't start. With the fix, sessions on a cloud provider or a gateway start only for developers signed in to our organization.

**Blocking: the target list.** Take out any computer that also runs Claude Desktop on our provider. Those computers must not get `enforceAnthropicSignIn` or `requiredMinimumVersion`. The first key makes Claude Code turn away sessions that Claude Desktop starts, including those of signed-in developers, which halts the Claude and Code tabs and scheduled tasks.

**Before deployment: release channel.** `requiredMinimumVersion` blocks earlier versions, among them the versions that ignore `enforceAnthropicSignIn`. Anyone on the `stable` release channel can't start Claude Code until that channel reaches 2.1.336, so move those developers to `latest` first.

**Before deployment: API keys.** Ask developers to remove their Anthropic API keys. With `forceLoginOrgUUID` in place, Claude Code doesn't start a session that has one.

**Question.** Do any of these computers use `allowedAdminConsoleOrgUUIDs`? On those, keep that setting in place of `forceLoginOrgUUID`.

**Missing key.** We set a retention period under `HKCU`. Claude Code ignores `HKCU` as soon as the computer has managed settings, so add the period to this file as `cleanupPeriodDays`.